Auction catalogues matter only until the hammer falls. A developer at an online antiques auction house uploads each catalogue so Claude can answer bidder questions, and wants the upload to stop being usable once the three-day sale ends. The Files API on Claude Platform covers this at upload time. In the Anthropic PHP SDK (0.43.0 or later, with no beta header), pass `expiresInSeconds` to `$client->files->upload()`:

```php
use Anthropic\Core\FileParam;

$catalogue = $client->files->upload(
    file: FileParam::fromString($content, 'catalogue.txt', contentType: 'text/plain'),
    expiresInSeconds: 259200,
);
```

The 259,200 seconds are counted from the upload. After that point, any message that references `$catalogue->id` fails, so the bidder chat should stop sending that ID when the sale closes. Expiry does not guarantee that the data is deleted. Before depending on it for data handling, read File expiration at `https://platform.claude.com/docs/en/build-with-claude/files.md`.